**Answering a paused session and returning custom tool output**

Returning the output of a custom tool, one that the client executes, to a Claude Managed Agents session takes an event carrying the call's id and the content:

```json
{"type":"user.custom_tool_result","custom_tool_use_id":"<id>","content":[{"type":"text","text":"..."}]}
```

Approving or refusing a tool call is a different case. It arises when `session.status_idle` arrives with a `stop_reason.type` of `"requires_action"`. The client answers with the event id as `tool_use_id`, a `result` of `"allow"` or `"deny"`, and a `deny_message` field. That answer is the `user.tool_confirmation` event.